**Q: My agent only browses public websites with the browser toolset in the Anthropic TypeScript SDK. Is there really any risk in that?**

Yes. With `browser_toolset_20260801`, the pages the model visits steer its actions. A page can try to point the browser at internal services, pull files off the host or trigger consequential actions. Before your driver (your subclass that reaches the browser) runs against anything but a throwaway profile, put all seven safeguards in place:

1. Pass a `urlPolicy`.
2. Intercept requests in the driver.
3. Put egress rules on the browser's container.
4. Pass a `filePolicy`, or leave `file_upload` off.
5. Gate consequential member tools with `confirm`.
6. Isolate the browser.
7. Treat everything a page returns as untrusted.

These are not alternatives to pick from. Egress rules, for example, back up interception, which does not see every request.